**Planning worksheet: preparing for self-hosted Claude Managed Agents**

Complete these lines before you install the server, which connects only to a defined set of destinations.

**Access.** Has your Anthropic account team granted your request? Access to self-hosted Claude Managed Agents must be requested. If your Claude Console organization already has it, sign in to the Claude Console and switch to that organization.

**Model access hosts**
- The inference provider, which answers model calls: ______
- The services that issue the server's credential for model calls, if the credential comes from a service: ______
- A cloud provider's model-listing service, if the provider lists its models on a separate service: ______

Leave out sites for web search and web fetch. Those tools start off, you enable them in the server's settings, and the inference provider runs them where it offers them.

**Hosts that you run, allow, or list**
- The server's database: ______
- Allowed MCP servers: ______
- Allowed Git hosts for the repositories that sessions use: ______
- OAuth authorization servers for workload authorization grants: ______
- Token endpoints that those servers name, or that refresh `mcp_oauth` vault credentials, each on a host in `mcp.allowed_hostnames`: ______

**Hosts that exist only if configured**
- OpenTelemetry collector: ______
- Identity providers for single sign-on: ______
- Secret manager or key management service, plus the services that issue the server's credential for it: ______
- Any other service that you configure the server to call: ______

Once the server runs, compare this sheet with your egress proxy or firewall log and look for any host that the server contacted but the sheet lacks.